**Q: We've run Claude Code telemetry for a while, and prompts only appear if we opt in. Before we turn on the same thing for Claude Cowork, is there anything different we should know?**

The default is reversed. Claude Cowork includes prompt content in its OpenTelemetry (OTel) output by default, while in Claude Code prompt content is opt-in. Once an admin configures the OTLP endpoint in Claude Cowork's Organization settings, prompts flow to it along with tool invocations, user identity and session context. Anthropic Deputy CISO Jason Clinton's guide to agentic AI gives this advice: if your retention or privacy review has an opinion about prompt content in your SIEM, the system where your security team investigates events, get that settled before you turn the stream on.